**My retriever sometimes returns a chart image, and sometimes a chunk whose text is blank. Okay to pass those through to Claude inside search results?**

Filter out both. In a Claude API `search_result` block, the content type for citable documents of your own, every item in the `content` array must be a text block. That means `type` is set to `"text"` and `text` is a non-empty string, which rules out your blank chunks. Search results hold text only, so images and other media are not supported inside `content`, which rules out the chart. A valid array looks like this:

```json
"content": [
  {"type": "text", "text": "Keys can be generated from the dashboard."}
]
```